The people tab of a coworking company's admin dashboard loads completely, while the teams tab stops after one batch. Both tabs call one home-made loop that sends the last ID it saw to get the next batch from the company's Claude Enterprise (claude.ai) organization.

That loop suits only half of the lists, because the Admin API pages user-management results in two styles. Member and invite lists, such as `GET /v1/organizations/users`, are ID-based: the request carries `before_id` or `after_id`, taken from the response's `first_id` and `last_id`, and paging ends when `has_more` is `false`.

Group and custom-role lists, such as `GET /v1/organizations/rbac_groups` and `GET /v1/organizations/rbac_roles`, use an opaque cursor, a value that is handed back without being parsed or edited. The teams tab should copy `next_page` from each response into the `page` parameter of the following request and stop when `next_page` is `null`.